**Troubleshooting: an exact-match score stops making sense on chat questions**

*Symptom.* You copied the Python scoring code from the leg-counting example in the Claude Cookbook recipe "Building evals" (March 3, 2024) and pointed it at open-ended prompts. Reasonable replies are graded False.

```python
def grade_completion(output, golden_answer):
    return output == golden_answer

grades = [
    grade_completion(output, question["golden_answer"])
    for output, question in zip(outputs, eval, strict=False)
]
print(f"Score: {sum(grades) / len(grades) * 100}%")
```

Here `outputs` is the list of Claude's completions, and `eval` is the list of test items, each holding a golden answer (the reference for a correct reply).

*What the code does.* It pairs every output with its question through `zip`, gathers True/False grades and reports the percentage that are True. On the recipe's three leg-counting questions it printed 100.0%, because each output was a bare number equal to the stored string.

*Cause.* The arithmetic is fine, but the task has changed. Questions of the kind a general-purpose chat assistant receives can draw widely varying answers, which cannot be graded with code.

*Fix.* One option is human grading, with each golden answer rewritten as criteria. The recipe's workout question is a model for this:

| Status | Content |
|---|---|
| Must include | 50+ reps of pulling leg exercises, 50+ reps of pulling arm exercises, ten minutes of core |
| May include | Stretching or a dynamic warmup |
| Must not include | Any other meaningful exercises |
| Counts as pulling | Deadlifts (legs), rows (arms) |
| Does not count | Squats, presses, which are pushing exercises |

A person can check many different workout plans against these criteria, whereas string equality accepts only one exact text.